**How to rebuild a thinking block from a Claude Messages API stream**

A thinking block holds Claude's reasoning text. In a streamed Messages API response, both the text and the block's signature arrive as deltas inside `content_block_delta` events.

1. Watch the three block events. `content_block_start` provides a `content_block` and an `index`, `content_block_delta` provides a `delta` and an `index`, and `content_block_stop` provides only the `index` alongside its `type`.
2. Check `delta.type`. Five values are possible: `text_delta`, `input_json_delta`, `citations_delta`, `thinking_delta` and `signature_delta`. Their payload fields are `text`, `partial_json` (a string), `citation`, `thinking` and `signature`, in that order.
3. Append each `thinking` value. A `thinking_delta` holds incremental text, and joining the values of successive events yields the block's full `thinking` value.
4. Store the `signature`. It comes in a `signature_delta` event just before the block's `content_block_stop`.

This plain Python function takes events already parsed from JSON into dictionaries:

```python
def collect_thinking(events):
    text, signatures = {}, {}
    for event in events:
        if event["type"] != "content_block_delta":
            continue
        i, delta = event["index"], event["delta"]
        if delta["type"] == "thinking_delta":
            text[i] = text.get(i, "") + delta["thinking"]
        elif delta["type"] == "signature_delta":
            signatures[i] = delta["signature"]
    return text, signatures
```

The signature is an opaque value, so the function saves it without parsing it. It serves to verify that Claude generated the block when the block is passed back to the API. A handler that reads only `thinking_delta` events ends up with the text and no signature.